**When asking Claude to publish the artifact again is enough**

A plain request to publish again is the remedy in one case of a blocked artifact publish in Claude Code: the repeat was stopped, but the artifact has seen no change since, and Claude ended its work without publishing. Check the close of the red line to confirm. A message that opens with `Not published: Claude sent the same content again` or `Not published: Claude sent its changes again`, says `The artifact hasn't changed since`, and finishes with `should go through` is this case.